Running managed-agent sessions on hardware you control, while letting the agent keep memories from one session to the next, can be done with a polling host and per-session containers. The host watches a self-hosted environment through the `ant` CLI and launches a separate Docker container whenever it claims a session. Anthropic's claude-quickstarts repository demonstrates this arrangement with a persistent memory store in the docker-memory demo, at `managed-agents/self-hosted-sandboxes/docker-memory`.